# Design Note: Environment Settings for a Multi-Cloud Java Deployment

**Context.** Our reporting service uses the Anthropic Java SDK and is deployed to three targets. In this SDK a `Backend` is the object that connects the client to a cloud platform. We create each one with its `fromEnv()` method, so the deployment manifests must supply what that method reads. Each backend also offers `builder()` as an alternative.

| Target | Dependency | Factory | What it reads |
|---|---|---|---|
| Claude Models on Google Cloud (Google managed) | `com.anthropic:anthropic-java-vertex` | `VertexBackend.fromEnv()` | `CLOUD_ML_REGION`, `ANTHROPIC_VERTEX_PROJECT_ID`, Application Default Credentials |
| Claude Models on Google Cloud (Anthropic managed) | `com.anthropic:anthropic-java-google-cloud` | `GoogleCloudBackend.fromEnv()` | `ANTHROPIC_GOOGLE_CLOUD_WORKSPACE_ID`, `ANTHROPIC_GOOGLE_CLOUD_PROJECT`, Google Application Default Credentials |
| Claude Platform on AWS | `com.anthropic:anthropic-java-aws` | `AwsBackend.fromEnv()` | `ANTHROPIC_AWS_WORKSPACE_ID`, the AWS default region/credential chain |

**Observations.** The two Google Cloud targets both rely on Application Default Credentials, but they name the project through different variables. A manifest written for `VertexBackend` sets `ANTHROPIC_VERTEX_PROJECT_ID`, while one written for `GoogleCloudBackend` sets `ANTHROPIC_GOOGLE_CLOUD_PROJECT`, so we keep the manifests separate.

**Beta status.** Two of the three integrations are in beta: `GoogleCloudBackend` for the Anthropic managed offering, and the Claude Platform on AWS integration that uses `AwsBackend`. The manifests carry a comment saying so.

**Logging.** One more environment variable turns on the SDK's logging. Staging sets `ANTHROPIC_LOG` to `info`:

```bash
export ANTHROPIC_LOG=info
```

An engineer who needs more verbose output changes the value to `debug`:

```bash
export ANTHROPIC_LOG=debug
```